Aisha's afternoon has become a string of approval clicks. Claude Code, routed through her startup's LLM gateway, says auto mode can't check actions, and typing `/clear` changed nothing.

Auto mode's classifier checks actions before they run. The prompts or denials appear when the server's checks aren't reaching the session and the API has stopped accepting Claude Code's fallback classifier requests. On Claude Code v2.1.337 or later, three steps stop them:

1. Have the gateway pass the server's checks through. That includes forwarding the `anthropic-beta` header (on the Amazon Bedrock InvokeModel format, the `anthropic_beta` body field) and the `safeguards` body field unchanged, and keeping `safeguard_results` in responses.
2. Remove `CLAUDE_CODE_AUTO_MODE_SERVER=0` if she set it, and remove `CLAUDE_CODE_DISABLE_EXPERIMENTAL_BETAS=1` if the gateway doesn't need it. Either variable can turn the server's checks off.
3. Restart Claude Code, because `/clear` isn't enough.